The Validate External Key endpoint of the Claude API (beta organization API) can be called from curl as a POST with an empty body. The key's ID comes from `$EXTERNAL_KEY_ID`, and `$ANTHROPIC_API_KEY` is sent as a bearer token:

```bash
curl https://api.anthropic.com/v1/organizations/external_keys/$EXTERNAL_KEY_ID/validate \
    -X POST \
    -H 'Content-Length: 0' \
    -H 'anthropic-version: 2026-10-21' \
    -H "Authorization: Bearer $ANTHROPIC_API_KEY"
```

The call checks that key's config against the customer's KMS.